Tokens are the unit in which Claude Enterprise usage is measured. Long prompts consume more tokens, and so do long conversations. Sessions in Claude Code and Claude Cowork are significantly more token-intensive than chat, and one long coding session can use many more tokens than a typical chat session. Users can check their own usage under Settings → Usage.